**Q: Can Claude actually put something on my phone's Home Screen, or does it only work inside the app?**

It can. On December 14, 2026, Anthropic announced that you can ask Claude to build custom widgets for the Home Screen of an iPhone, iPad, or Android device. These are personal widgets for information you want to check quickly. The feature launched in beta, and at launch it was available on the Pro, Max, and Ultra plans. You need to update the Claude app before you can use it. Once the app is updated, you ask Claude to make a Home Screen widget and describe what you want it to show.